A record of attempts to break a Claude product's restrictions should start before launch and grow over time. New results are added whenever the model changes, the prompt changes, or a feature changes, since each of those calls for trying again. For offerings meant to be non-promptable, which rely on limits enforced by the product, Anthropic lists this practice as the guardrail "Test the limit."